**What JSON do I put in the body when archiving a Managed Agents agent with curl? I figured a POST needs a payload.**

This POST has no body. The beta Archive Agent endpoint identifies the agent through the URL path, and the example call to the Claude API states the empty body with `Content-Length: 0`:

```bash
curl https://api.anthropic.com/v1/agents/$AGENT_ID/archive \
    -X POST \
    -H 'Content-Length: 0' \
    -H 'anthropic-version: 2026-10-21' \
    -H 'anthropic-beta: managed-agents-2026-04-01' \
    -H "Authorization: Bearer $ANTHROPIC_API_KEY"
```

Set `AGENT_ID` to the unique identifier of the agent and `ANTHROPIC_API_KEY` to your key, which travels as a bearer token in the `Authorization` header. The `-X POST` flag sets the method, since no data argument is given.